**Running a cloud task once or on cron**

A cloud Claude Code task can run just once, or it can follow a cron schedule. To choose either, open the New scheduled task dialog in Claude Code on the web and use its frequency menu, which gained the entries One-time and Custom in release 2.1.334 of Anthropic's agentic coding tool.